Ending another member's Claude sessions from settings depends partly on who that member is. On Team and Enterprise plans, the Primary Owner can't be targeted, your own account can't be targeted, and only Owners can sign out other Owners. For an eligible member, open Organization settings > Members and click the three-dot "..." menu at the right of their row. The entry to pick is "Sign out everywhere," which is in beta.